An infrastructure lead whose teams work across several clouds needs to know where Anthropic's misuse detection without retained data can run, and who operates it in each place. Enterprise Frontier Safeguards (EFS) is available on the Claude Platform, Claude Platform on AWS, Amazon Bedrock and Claude on Google Cloud. At the public beta launch, Anthropic said support for EFS in Microsoft Foundry was coming soon. The operator depends on the route. When EFS is used through Amazon Bedrock or Claude on Google Cloud (Google Managed), the cloud provider operates it, and the end-to-end data flow stays within that cloud's boundary. A team on Amazon Bedrock, for example, would have EFS operated by its cloud provider, with the data flow remaining inside that cloud.